Comparative latency is a rating that places a Claude model relative to the current lineup. Claude Opus 5.6 is rated Moderate, as is Claude Fable 5.2, while Claude Sonnet 5.6 is Fast and Claude Haiku 5.5 is Fastest. The labels compare models with one another and are not response times. The latency an application actually sees depends on prompt length, output length and thinking effort.